**Assigning roles to references in a QuickDesign prompt**

To keep a subject recognizable and a product accurate, the QuickDesign skill (anthropics/claude-plugins-community) gives each reference image a role. The identifying details of `@Image1`, the subject, must stay identical. The held or worn item must match `@Image2` exactly in textures, colors, stitching and brand text, with `@Image3` as a further product reference if supplied, and nothing invented. After scene, pose and lighting comes a final clause:

```
ANATOMY GUARD: exactly five fingers per hand, no extra digits, two normal feet,
hands and wrists clearly connected to forearms.
```

These parts form the skill's compact prompt skeleton for Nano Banana 2 (Gemini 2.5 Flash Image).